`configs`, the per-tool override object in an `mcp_toolset`, may contain tool names that don't exist on the server. In the Claude Messages API's MCP connector (beta), an unknown tool name is accepted and is not a validation error, because a remote Model Context Protocol server's tools can change. Server names are treated differently: the toolset's `mcp_server_name` must match a server defined in the `mcp_servers` array.